# Scenario: a gateway deployment of Claude Desktop across two updates

A platform team routes Claude Desktop inference through its own gateway and sends telemetry to an OTLP collector. It updates devices to v2.37337.1 (2026-10-13) and then to v2.42304.0 (2026-10-15). Four findings follow.

**Requests arrive at the gateway without the team's headers.** The configuration still says `inferenceGatewayHeaders`. v2.37337.1 made that an unrecognized key with no deprecation notice, and sent no custom inference headers until `inferenceCustomHeaders` was set. The team renames the key.

**A tool that calls the gateway's host can't reach it.** The team had relied on automatic additions to `coworkEgressAllowedHosts`, the managed list of allowed hosts. v2.37337.1 ended those additions for the hosts of the inference provider, the gateway and the OTLP collector, and for `api.anthropic.com`. The team lists the gateway's host because a tool calls it, and checks the others by the same test.

**Chat's file analysis can now reach that host as well.** After v2.42304.0, commands in the file-analysis sandbox (`chatAdvancedFileAnalysisEnabled`) were able to reach whatever `coworkEgressAllowedHosts` lists. A second department that has no list finds that its sandbox commands have no network access, and an empty list gave the same result.

**The interface differs where features are off.** The team runs with `modelCatalogEnabled` set to `false`, and from v2.37337.1 the picker's names, descriptions and effort options came from the catalog bundled with the app. On devices where `coworkTabEnabled` is `false`, Cowork tasks remained in the sidebar and opened read-only instead of disappearing.